A honeymoon-itinerary builder uses three Claude models: Claude Opus 5.6 plans routes, Claude Sonnet 5.6 chats with couples, and Claude Haiku 5.5 tags venues. Its developer needs numbers for the app's throttles, measured in requests per minute (RPM), input tokens per minute (ITPM) and output tokens per minute (OTPM).

On the Claude API, three separate sets of limits apply, all with identical figures:

| Tier | RPM | ITPM | OTPM |
| --- | --- | --- | --- |
| Start | 4,000 | 2,000,000 | 400,000 |
| Build | 10,000 | 5,000,000 | 1,000,000 |
| Scale | 13,000 | 10,000,000 | 2,000,000 |

One set is shared by Claude Opus 5.6 and Claude Opus 5.5. A second is shared by Claude Sonnet 5.6 and Claude Sonnet 5.5. Claude Haiku 5.5 has the third to itself. The app needs three throttles, and any Claude Opus 5.5 traffic counts against the same one as Claude Opus 5.6.